**Seeing and adding the members of a workspace**

Who belongs to a given workspace? The Claude API answers through `GET /v1/organizations/workspaces/{workspace_id}/members`, an endpoint named List Workspace Members. Creating a member in that workspace uses the very same URL with the `POST` method, and that operation is named Create Workspace Member. These calls concern one workspace, whereas `GET /v1/organizations/users` lists the members of the organization.